**Does zero data retention change what an organization can do with the Claude Tag API?**

Yes, it narrows the requests that the organization can make. The Claude Tag API is a beta for changing and auditing how Claude Tag, Claude as a teammate in Slack, is set up in channels and workspaces, and it is open to Claude Enterprise organizations only. Among those, an organization with a restricted compliance configuration can send just two kinds of request: `GET` and `DELETE`. Zero data retention is one example of such a configuration.

Requests with any other HTTP method aren't available to that organization. Keep in mind that removing a channel from Claude Tag can't be undone, because it deletes the channel's sessions and memory.